An associate at a buyout fund has just seen a deal close, and her partner wants a plan for improving the acquired business. She would like a single command that starts that work in Claude.

The private-equity vertical plugin in Anthropic's anthropics/financial-services GitHub repository includes one. A vertical plugin bundles skills, slash commands and data connectors for one area of financial services. Its value-creation slash command, defined in `commands/value-creation.md`, opens with this header:

```
---
description: Build a post-acquisition value creation plan
argument-hint: "[company name]"
---
```

The description states the purpose, which matches her task because the plan covers the period after an acquisition. The argument hint shows what she can type after the command: the name of the company. That argument is optional. The repository's README says outputs are drafts staged for sign-off by a qualified professional.